Adding a dependency to the Anthropic SDK for Java, or bumping a version in `gradle/libs.versions.toml`, can make the build fail. The cause is strict-mode dependency locking, under which resolving a configuration that has no matching lock state is an error. In the anthropics/anthropic-sdk-java repository, that lock state is the resolved dependency graph that each module and `buildSrc` pins in a checked-in `gradle.lockfile`.